**Should I make every tool async?**

*Async tools on the Claude Messages API sound like a free win. I was planning to convert all my custom tools, including a lookup that comes back in two seconds.*

Leave the lookup alone. Async tools, where your application answers a call at once and sends the output afterward, are intended for custom tools that need minutes. Typical cases are a test run, a build, or a job that executes on another system.

Delivering a result later is not free: it usually takes one more request and one more response. When a tool finishes within seconds, returning an ordinary tool result is the simpler design. Convert only the tools that run for minutes.